SIGTERM and SIGINT are the two signals that `ant beta:worker poll` treats as a request for a clean exit. This `ant` CLI command runs the fixed-toolset worker for a self-hosted Claude Managed Agents environment, executing tool calls on your own infrastructure. On receiving either signal, the worker first drains the work it has in flight and only then exits.